A report script at a travel startup crashes on a few Claude API keys. Lena, the developer, traces the failure to a line that reads a Workspace ID from every key record, and these records do not contain one.

In the Claude API's `APIKey` object, the `scope` field says where a key belongs, and some keys belong to the organization. Their `scope` is:

```json
{"type": "organization"}
```

This value means the key has no Workspace, so there is no `workspace_id` to read. Only two sorts of key can have it: an Admin API key, or a principal-bound key, meaning one that acts as a User or a Service Account. Lena's fix is to check `scope.type` and read `workspace_id` only when the type is `"workspace"`.